Most edits in the `anthropic` Python SDK upgrade from 0.x to 1.x are mechanical, with a single exception: code that sends prompts to `/v1/complete` must be rewritten call by call around `client.messages.create()`. The reason is that 1.x drops Text Completions, on `AnthropicBedrock` too. Signs of affected code are `client.completions.create()`, the `Completion` types, and imports of the `HUMAN_PROMPT` or `AI_PROMPT` constants from `anthropic`, none of which exist in 1.x.